Dmitri looks after build machines for a game studio, where tools are installed in advance in a folder of his choosing. He typed only a program's bare file name into a workflow and wants to know where it will be searched for.

The Claude Code Base Action, a thin wrapper that installs and runs Claude Code in GitHub Actions, has an input named `path_to_claude_code_executable` that points to a custom Claude Code executable. A name without a slash is looked up on `PATH` only, the list of directories searched for programs. If Dmitri's folder is not on `PATH`, the bare name will not reach his copy, so he writes a path that contains a slash.

A second input, `path_to_bun_executable`, points to a custom Bun executable. Both inputs are optional and empty by default.